**Q: Can an MCP client find skills through a server and pull in their instructions? What would I declare?**

It can, through the official Model Context Protocol (MCP) extension named Skills over MCP. The extension lets a client discover skills and read their instructions and supporting files. The identifier is `io.modelcontextprotocol/skills`.

Support has to be declared on both ends. The client and the server each declare it in the `extensions` field of their capabilities, and without both declarations the client doesn't use the extension. Coverage varies by client: in the community-maintained MCP Extension Support Matrix, ChatGPT, Cherry Studio and Microsoft Agent Framework are each marked as having partial support for Skills over MCP.